**Q: I'm on the sell side of an acquisition and juggling several bidders. Can Claude help run the data room if we use DocSend?**

Yes. M&A and due diligence is one of the workflows that the DocSend connector for Claude is listed as supporting. On the setup side, Claude can create and manage data rooms, add content to them, grant or update access, and create secure links. On the monitoring side, it can review buyer activity and identify the most engaged parties. With several bidders, you could ask Claude in plain language to update one buyer's access and then tell you which parties have been most active in the room. The connector works with your authorized Dropbox DocSend data and respects the access controls you already have in place.